**Q: What's in a Claude Code error report, and who gets it?**

An error report contains error messages and stack traces from Claude Code's own internals. It is sent over TLS to a third-party error tracking service.

Before anything leaves your machine, Claude Code redacts known patterns of secrets, file paths, email addresses, and other personal information. The redaction happens locally and works by matching known patterns.

To stop error reports, set the environment variable:

```
DISABLE_ERROR_REPORTING=1
```

This switch covers error reports only. Usage metrics, the other kind of operational telemetry, have a separate opt-out.